**The Bedrock setup wizard in Claude Code**

The Bedrock setup wizard is an interactive flow added in Claude Code 2.1.92 for users connecting through Amazon Bedrock. It opens from the login screen when the user selects "3rd-party platform". From there it guides the user through four things: AWS authentication, region configuration, credential verification and model pinning.